The admin at an engineering firm wants to request the safeguards program just to look around, expecting to back out with a click if it doesn't suit the firm's specification-writing tool. A colleague worries about the opposite: that live traffic will change the moment access arrives.

Getting access to Enterprise Frontier Safeguards (EFS, in beta) on Claude Platform on AWS works differently from both expectations. Access doesn't turn EFS on for any workspace; an Organization Admin does that separately for each workspace. What access does change is organization-wide: it turns on the Compliance API for the organization.

Backing out isn't self-service. An organization can't remove its own EFS access, and the way to have it removed is to contact the Anthropic account team. The firm should decide whether it accepts the Compliance API being on before it gets access.